**The `signature` field of an empty thinking block**

The `signature` of a thinking block in a Claude API response holds Claude's reasoning in encrypted form. For that reason, a thinking block whose text is empty is still complete. On models with preserved thinking, such as Claude Opus 5.5, each assistant turn has to be returned exactly: the response's whole `content` array, in its original order, with empty-text thinking blocks included. Serializers, filters, and stream parsers can break this requirement. One exception exists: a turn that holds a `fallback` block follows a separate rule of its own.